`IZoomVideoSDKVideoHelper` in the Zoom Video SDK for Windows manages the local user's camera devices and preview. `getCameraList()` returns the available cameras as `IVideoSDKVector<IZoomVideoSDKCameraDevice*>*`, and `getNumberOfCameras()` returns their count as `uint32_t`. `switchCamera(deviceId)` changes the device and `rotateMyVideo(rotation)` rotates the camera output; both return `bool`. `startVideoCanvasPreview(hwnd, aspect, resolution)` previews the local video, where `hwnd` is a window handle, and `stopVideoCanvasPreview(hwnd)` ends that preview. The Zoom plugin's Windows API reference lists these methods.

```cpp
uint32_t count = video->getNumberOfCameras();
bool switched = video->switchCamera(deviceId);
video->startVideoCanvasPreview(hwnd, aspect, resolution);
video->stopVideoCanvasPreview(hwnd);
```